# Public Company and Entity Management: two setup modules compared

The cold-start-interview skill of Anthropic's claude-for-legal corporate-legal plugin is modular, and each module runs only when its practice area is active. Parts 2P and 2E collect information in different ways.

| | Public Company (Part 2P) | Entity Management (Part 2E) |
|---|---|---|
| Time | 3–4 minutes | 2–3 minutes |
| Opening request | Exchange, fiscal year end, filer status | An org chart or entity list, even a rough spreadsheet |
| Config heading | `## Public Company` | `## Entity Management` |

**Part 2P consists of questions.** The exchange is NYSE, Nasdaq or other, and the filer status is large accelerated, accelerated or non-accelerated. The remaining questions address the disclosure committee (whether there is one, members such as the CFO, CAO, IR or Legal, and a quarterly pre-earnings or as-needed schedule), §16 reporting, the insider trading policy, and legal's role and lead time in earnings call prep.

**Part 2E prefers a document,** on the reasoning that an upload is faster and more accurate than memory. The document yields entity names and types, jurisdictions of formation, the ownership chain and percentages, and dormant or inactive entities. Questions serve as the fallback and produce a starter entity table. They ask for the active entity count, key jurisdictions, registered agent, entity management system or spreadsheet, cap table tool, subsidiary governance cadence, and intercompany services agreements, IP licenses or loans. One more question asks who owns annual reports, foreign qualifications and registered agent renewals.

**The modules also differ in what follows setup.** Entity Management has a skill available now, `/corporate-legal:entity-compliance`. The interview's closing summary says Public Company skills are coming in a future release, and that this part of the practice profile (the plugin's config file) is ready to populate when they ship.